Office Agent metrics and Cowork metrics on a user-activity record are examples of per-product metric objects in the Claude Enterprise Analytics API. Such objects are present on every record. When an organization has no usage of the product, the object holds zero counts and is not `null`. Chat and Cowork unified, which brings Cowork's features into claude.ai chat, is the exception: deployments that do not offer it receive none of its fields. An individual field inside an object can be `null`, which means the value is not available.